According to its listing in the Claude plugin marketplace, the Sentry plugin for Claude Code detects patterns across error types automatically and investigates root causes, offering actionable fix suggestions. The listing adds that the plugin quantifies user impact and prioritizes issues by severity, which it presents as a way of helping developers focus on what matters most.